**Q: We archived a workspace a while ago, but it's still listed on a telemetry destination. I assume archived workspaces are frozen and I'm stuck with the entry?**

You can clear it. The Claude API lets you remove an archived workspace from a telemetry destination's workspace list, using the same Remove a Telemetry Destination Workspace call as for any other workspace:

```bash
curl https://api.anthropic.com/v1/organizations/telemetry_destinations/$DESTINATION_ID/workspaces/$WORKSPACE_ID \
    -X DELETE \
    -H 'anthropic-version: 2026-10-21' \
    -H "Authorization: Bearer $ANTHROPIC_API_KEY"
```

Set `$WORKSPACE_ID` to the archived workspace's `wrkspc_...` ID and `$DESTINATION_ID` to the destination's `tdst_...` ID. The usual error rules apply: a workspace that isn't on the list gets a 404, and a destination with `workspaces.type` set to `all` gets a 400.